**After we tidied up old environments, a Managed Agents schedule stopped and `deployment.paused` showed up. I thought pausing was always manual?**

A pause can also be automatic. The Claude Managed Agents webhook `deployment.paused` fires in two cases: when a deployment is paused by request, and when a scheduled run fails with a non-recoverable error. The non-recoverable cases are an archived subagent and an archived or missing environment, so your cleanup is the likely cause if it removed the environment that this deployment uses.

Recoverable failures, including rate limits, do not auto-pause a deployment. That means `deployment.paused` is not a general failure alarm. To see scheduled runs that did not create a session, subscribe to `deployment_run.failed` too. When the deployment is unpaused and the schedule resumes, `deployment.unpaused` fires.